`SystemInitData` is a TypedDict that version 0.2.166 of the Claude Agent SDK for Python added to type the payload of the init system message. It came with the nested types `SystemInitMcpServer`, `SystemInitPlugin` and `SystemInitPluginError`, and with the literals `FastModeState` and `FastModeDisabledReason`. Casting the message's `data` to it gives typed access to fields such as `capabilities`, `model` and `mcp_servers`.

```python
from typing import cast

init = cast(SystemInitData, msg.data)  # msg is the init system message
print(init["model"])
```